**A session with `/plugin-dev:create-plugin`, phase by phase**

This timeline follows the eight-phase plugin creation workflow in Anthropic's plugin-dev plugin for Claude Code, noting where Claude loads a skill and where it stops for the user. From start to finish, Claude is told to track progress with TodoWrite, load skills with the Skill tool, use the specialized agents agent-creator, plugin-validator and skill-reviewer, ask for confirmation at key decision points, and treat plugin-dev's own patterns as reference examples.

- **Phase 1, Discovery.** Claude waits for the user to confirm the plugin's purpose.
- **Phase 2, Component Planning.** The plugin-structure skill is loaded, and the user then approves the component plan.
- **Phase 3, Detailed Design.** A third pause lets the user decide to proceed to implementation.
- **Phase 4, Plugin Structure Creation.** No decision point is listed after this phase.
- **Phase 5, Component Implementation.** Claude loads skill-development, agent-development, hook-development, mcp-integration and plugin-settings as needed. The command-development skill is loaded only for the legacy `commands/` layout.
- **Phase 6, Validation & Quality Check.** The agents use skills automatically. Afterward the user chooses between fixing issues and proceeding.
- **Phase 7, Testing & Verification.** The fifth and last stop asks the user whether to continue to documentation.
- **Phase 8, Documentation & Next Steps.** Claude marks all todos complete and summarizes the plugin's name and purpose, the components created, key files and their purposes, and the total file count and structure. It lists next steps: testing, publishing to the marketplace if desired, and iteration based on usage. Suggesting additional components, integrations or testing strategies is optional.